ECR, S3 buckets, CloudFront and IAM roles are all deployed by a single CDK step in the Long-Horizon Coding Agent Demo, and that step is:

```bash
make deploy-infra
```

One task comes before it in the archived anthropics/riv2025-long-horizon-coding-agent-demo repository: running `cp Makefile.local.example Makefile.local` and filling in four values in the new file, namely the AWS profile (AWS_PROFILE), region (AWS_REGION), VPC (VPC_ID) and repository (GITHUB_REPO).